**Which fields come back when Terraform reads an Anthropic memory store?**

Seven read-only attributes are exposed by the `anthropic_beta_memory_store` data source in the Anthropic Terraform provider: `id`, `name`, `description`, `metadata`, `created_at`, `updated_at` and `archived_at`. The `id` is the `memstore_...` ID of the store, which is a named container for agent memories. The three timestamps, `created_at`, `updated_at` and `archived_at`, are strings in RFC 3339 format. They record when the store was created, last changed and archived. If the store hasn't been archived, `archived_at` is `null`, so that attribute tells you whether a store is archived.